A workflow lets Claude focus on one subtask at a time. Because a workflow is a predefined series of calls to Claude in which a big task has been divided into smaller, more specific parts, Claude's attention goes to a single part rather than the entire job. The result is generally higher accuracy, which counts among the main benefits of the pattern.